`idValue` is the field in which the Zoom plugin's RTMS session-tracking example (anthropics/knowledge-work-plugins repository) stores the identifier of the meeting, webinar or session behind a Zoom RTMS media stream. For meetings and webinars it holds `meeting_uuid`; for Video SDK sessions it holds `session_id`. The value is saved in the `activeSessions` Map of active streams, next to a `startTime` taken from `Date.now()`:

```javascript
activeSessions.set(streamId, {
  startTime: Date.now(),
  idValue: payload.meeting_uuid || payload.session_id
});
```